**jdtls-lsp: manual installation of Eclipse JDT.LS**

The jdtls-lsp plugin for Claude Code documents a manual way to install its Java language server, Eclipse JDT.LS, in three steps:

1. Download the server from the Eclipse JDT.LS releases at https://download.eclipse.org/jdtls/snapshots/.
2. Extract the download to a directory, for example `~/.local/share/jdtls`.
3. Create a wrapper script named `jdtls` in your PATH.

The directory in the second step is only a suggestion, while `jdtls` is the specified name for the script.